Volumes of archived, deleted, or restore-lost sessions are at risk after a Docker Compose rollback of self-hosted Claude Managed Agents. These session volumes hold `/workspace` files, and the next upgrade deletes them for any session that was archived, was deleted, or disappeared when a database backup was restored. Having idle cleanup (the timed deletion of idle sessions' files) switched off makes no difference. Copy those volumes before you start the upgrade.